# How to start the ACME Tickets demo with `run_demo.py`

ACME Tickets is the entertainment example in the GitHub repository anthropics/commerce-agents. It runs two agents over one shared ticketing engine: a storefront agent for people buying tickets and a merchant portal agent for the people managing the shows.

**Step 1. Decide whether you need an API key.** Chat requires `ANTHROPIC_API_KEY`, placed either in the `.env` file at the repository root or in the environment. You can browse the catalog and use the portal's widgets without it.

**Step 2. Choose which web app to launch.** One script covers all three cases:

```bash
python scripts/run_demo.py entertainment               # API :8003 + storefront :3003
python scripts/run_demo.py entertainment --merchant     # API :8003 + portal :3103
python scripts/run_demo.py entertainment --all          # both web apps over one API
```

The API listens on port 8003. With no flag you get the storefront on port 3003. With `--merchant` you get the portal on port 3103 in its place. With `--all`, both web apps run against a single API.

**Step 3. Run the sample conversations.** The example's README lists three storefront turns: asking for seated tier options for The Headliner show on the Friday night, asking for a breakdown of the lower bowl price into face value and fees, and asking to hold two lower bowl tickets. You can type them yourself, or let a script run the same three turns:

```bash
scripts/smoke_chat.py --vertical entertainment
scripts/smoke_chat.py --vertical entertainment --merchant
```

The second command runs the portal's sample turns, which begin with a question about how the Friday Headliner show is pacing against comparable events.